**If I switch a Claude Code session's model from my phone, it keeps the effort level I'd saved for the model I was on. Correct?**

Correct, provided you have no effort level saved for the model you switch to. Claude Code 2.1.332 changed model switches made from the Claude mobile app or from claude.ai so that they keep the effort level you saved for the previous model when none is saved for the new one. The carry-over therefore depends on two things: the switch comes from the mobile app or claude.ai, and the new model lacks its own saved level.